An organization on a HIPAA-ready Enterprise plan might expect that what people enter on the claude.ai Security posture page is not kept, and so might one using zero data retention for Claude Code or customer-managed encryption keys. None of the three arrangements prevents it. For every control that someone attests to, Anthropic stores the most recent attestation (Completed, Accepted risk or Failed) and the comment saved with it, if there is one.